Singleton → Delegate → Subscribe is the universal three-step architecture pattern that the Zoom plugin's `video-sdk/linux` skill, in Anthropic's knowledge-work-plugins repository, gives for the Zoom Video SDK. Step one is to get the singleton, meaning the SDK, a helper, the session or the users. Step two is to implement the delegate, which holds the event callbacks. Step three is to subscribe and use the feature. The skill says that once this pattern is understood, any feature can be implemented.